**Two blind spots in a plugin security inventory**

A review job that reads only the plugin list in the Claude Enterprise Plugins API can miss a newer build that members have not been served, because the plugin-level fields reflect the served version alone. A mismatch between `latest_version_id` and `served_version_id` is the cue to call `GET /v1/organizations/plugins/{plugin_id}/versions`. The job may also underrate an older version, whose stored classification can be lower than its real reach. The fields affected are `reach` (both limits) and `content_scan` (the first).